**Q: How many months of cash does the business pulse want to see before it calls runway healthy?**

Six or more. In the business-pulse skill of Anthropic's Small Business plugin, the default cash runway bands are green at 6 months or more, yellow at 3–6 months, and red below 3 months. The green line is one of the thresholds tagged `# TODO: confirm with owner`, so the first pulse is meant to open with a note asking the owner to tune it. A business with four months of runway would show yellow under these defaults, and one with two months would show red.